**Before and After: How the Founder's Playbook Compares Two Ways of Building a Startup**

Anthropic's guide "The Founder's Playbook: Building an AI-Native Startup" contrasts the traditional route from idea to scale with what it sees founders doing in 2026. The first two rows below are the playbook's own claims, and the third comes from Y Combinator (YC) partner Jared Friedman, whom it quotes.

| Question | Earlier pattern | With AI |
|---|---|---|
| What does each new phase require? | A bigger team, a different skill set and a fresh funding round were expected. | AI has erased that expectation. |
| Who does the engineering? | The work took a team of engineers. | Agentic coding compresses it into work a founder can ship themselves. |
| How do YC startups build a product? | A year earlier they would have built it from scratch. | They build their codebases with AI-generated code. |

The earlier pattern follows what the playbook calls the traditional startup growth arc: validate → raise → hire → build → raise again → grow → hire more → repeat. In that sequence, raising money and hiring both come before building.

Agentic coding, in which AI carries out coding work for the founder, bears on that order, because the playbook says a founder can now ship what once needed an engineering team. On this basis it claims that in 2026 a good idea gets founders further than ever. Friedman described the shift among YC startups this way: "A year ago, they would have built their product from scratch—but now 95% of it is built by an AI."